**Where `"direct"` RBAC Groups come from in Claude Enterprise**

A source type of `"direct"` is what an RBAC Group, a group of users in the Claude Enterprise tenant, receives when it is created via the Claude Platform Organization API. Creation happens through `POST /v1/organizations/rbac_groups`, the Create RBAC Group endpoint. To view the groups in the tenant, send `GET` to that same path (List RBAC Groups), or fetch one by ID with `GET /v1/organizations/rbac_groups/{rbac_group_id}`, which is Get RBAC Group.